**Seeing which external key configs an organization has**

An administrator who wants an inventory of the external key configs in their own organization can get one from the Claude API with a GET request. The configs come back in a `data` array, split across pages when there are more than one page holds. The path to request is `/v1/organizations/external_keys`, and the operation is named List External Keys.

```bash
curl https://api.anthropic.com/v1/organizations/external_keys \
    -H 'anthropic-version: 2026-10-21' \
    -H "Authorization: Bearer $ANTHROPIC_API_KEY"
```